**`scheduleTokenRefresh()` and `refreshToken()` in `ZoomWebSocketClient`**

`scheduleTokenRefresh()` belongs to `ZoomWebSocketClient`, the example class in the Zoom plugin's WebSocket connection reference (anthropics/knowledge-work-plugins). It sets a timer for 5 minutes (300000 ms) before the access token expires. When the timer fires, `refreshToken()` requests a new token, closes the current socket with code 1000, and calls `connect()` again so that the client reconnects with a new token.

```javascript
scheduleTokenRefresh() {
  const refreshIn = this.tokenExpiry - Date.now() - 300000; // 5 min before expiry
  setTimeout(() => this.refreshToken(), refreshIn);
}

async refreshToken() {
  await this.getAccessToken();
  // Close and reconnect with new token
  this.ws?.close(1000);
  await this.connect();
}
```